**Q: I've run software teams for years. What's the fastest way to get people to trust work that comes from an AI agent?**

Build checks that the agent itself can use. According to Claude Academy's course on human-agent teams, this scales trust between humans and agents the most quickly. In practice, for every task you ask an agent to do, you give it a rubric, meaning a description of what "passing" looks like for that task. The recommendation covers every task, not only the large or risky ones. If the agent's first job is a morning briefing for the team, it gets a rubric describing a passing briefing, and when you add a second task, that task gets a rubric of its own.